**If my script denies a connector request through the Claude API, who is recorded as having resolved it?**

The API key that made the call. A denial through Deny Connector Request (`POST /v1/organizations/connector_requests/{directory_connector_id}/deny`) uses that key as `resolved_by`, and it uses one new `resolution_id`. The call denies every member waiting on the directory connector, and the returned Connector Request object has both `resolved_by` and `resolution_id` fields.

The key in question is an Admin API key with the `write:connector_requests` scope. Your script also has to send `anthropic-beta: ce-connectors-2026-09-16`, since the Connectors API is in beta. It is limited to Claude Enterprise organizations and is unavailable where HIPAA readiness is enabled.